A tool call that Claude sends from claude.ai to a private Model Context Protocol (MCP) server can be interrupted before it finishes. Developers who build tools that take a long time should design them so that running the same call again is safe. Making long-running tools safe to repeat is one of the best practices for MCP tunnels in Claude Enterprise.